**Missing conversation history on a remote machine in Claude Desktop**

For SSH sessions in Claude Desktop, Claude Code keeps a conversation's saved history on the remote machine, under `~/.claude/projects/` by default. That folder can be absent for your SSH user, for instance when the home directory isn't mounted. Bring the folder back and choose **Try again** to keep the conversation. Choosing **Start fresh** gives up the session's way back to the earlier conversation. Desktop signals that Claude Code couldn't locate the history with an error card titled `<host> doesn’t have this conversation`.